**Where do I find whose personal marketplace a plugin sits in, and what org-wide install setting applies to it?**

Ownership is in the `owner` field of the Claude Enterprise Plugins API. A plugin in a member's personal marketplace shows `{"type": "user", "user_id": "user_..."}`, which gives you the member's ID. A plugin that belongs to the organization shows `{"type": "organization"}`.

There is no organization-wide value to read for a member-owned plugin: `organization_installation_preference` and `organization_installation_preference_inherited` are both `null`. Only organization-owned plugins fill them in. There, the first field holds the organization-wide setting, and the second tells you whether that setting comes from the default of the plugin's marketplace.